Live observability of an agent built on Claude Managed Agents with the `launch-your-agent` skill stays in the Console. The page that the skill generates to describe the agent has a different job, and it should be quick to skim. For that reason two kinds of text are kept off it: never-dos and audience prose. These limits apply to the skill's overview page and are set out in the CLAUDE.md project file of the anthropics/launch-your-agent repository.